At a coffee roaster, a developer scrolls through screens of Kubernetes output by hand, hunting for proof that a coworker's inventory question in claude.ai reached the company's MCP server. The server sits behind a Claude Enterprise MCP tunnel deployed in the `mcp-tunnel` namespace.

One filtered command replaces the scrolling. It reads the `mcp-proxy` container, which is the tunnel stack's proxy, on the gateway pods and keeps only the finished requests:

```bash
kubectl -n mcp-tunnel logs -l app.kubernetes.io/component=gateway \
  -c mcp-proxy --prefix --tail=-1 --since=2m | grep "request completed"
```

Run it within 2 minutes of the tool call. The `--since=2m` flag covers that same window, so a developer who runs it later should ask the coworker to repeat the call. In the output, find the line whose `request_host` is the connector's hostname. A `status` of `200` or `202` at the time of the request shows a working tunnel.